**What do the tool names in the PaperOffice plugin for Claude look like?**

Every tool shown in PaperOffice's Claude marketplace listing starts with the prefix `po_`, followed by an area and then the specific operation. For OCR (text recognition) there is `po_aiocr_analyze`. Three anonymization tools appear: `po_anonymization_anonymize`, `po_anonymization_pii_detect` and `po_anonymization_redaction_apply`. Compliance is represented by `po_compliance_activate_worm`. The analytics group includes `po_analytics_due_dates_get` and `po_analytics_financial_overdue_get`, and the BI (business intelligence) group includes `po_bi_dashboard_get`. The names displayed are only part of the set, since PaperOffice says the plugin offers more than 300 tools.